**Why a finance section turns up in an incident lookup**

An on-call engineer pastes an incident number into his team's document assistant. One passage that comes back covers the incident. Another is about finances and never names it, and he suspects that the index is corrupt.

The more likely cause is semantic search, which matches on meaning and context. It may return sections that are semantically related to a query but don't contain the exact term. The Claude Academy course "Building with the Claude API" shows the same symptom in a RAG (retrieval-augmented generation) pipeline. A semantic search for "INC-2023-Q4-011" returned the cybersecurity section, which does contain the ID, along with a financial analysis section that doesn't mention the incident at all. The course's fix is to add lexical search, meaning exact-term text search, with the BM25 algorithm and to merge its results with the semantic ones.